Running the shopping agent from anthropics/commerce-agents on GCP Vertex AI starts with the `vertex` extra of the `anthropic` package and Application Default Credentials.

```bash
pip install "anthropic[vertex]"
```

Vertex writes dated snapshots with `@`, so the deployment guide gives `ShoppingAgent` the config `ShoppingAgentConfig(memory_model="claude-haiku-4-5@20251001")`. The platform itself is selected through the `client` argument, set to `AsyncAnthropicVertex(project_id="your-project", region="global")`.